`@claude review` is the comment that requests a new review from Code Review, the managed service that a Claude organization turns on for its GitHub repositories. Post it as a top-level pull request comment on the pull request you want Claude to review again.

```text
@claude review
```